**"Invalid `signature` in `thinking` block" and its look-alikes**

"Invalid `signature` in `thinking` block" begins the Claude API's prefix check error on models with preserved thinking, such as `claude-sonnet-5-5`, but a message that stops there is a different problem. So is one saying "cannot be modified", one about `budget_tokens`, and one about `temperature` or a prefilled reply. None of them says that the block is bound to a different conversation, and setting the beta option `prefix_mismatch_behavior` might not clear them.